**Placing a signature marker on a PDF page from Claude's coordinates**

An app uploads a PDF, asks Claude where the signature line is, and gets pixel values it cannot dependably place on the page. Pixels only make sense relative to a known image, and here the page image was produced on the server at a size the app never chose. That is how PDF support in the Claude API works. For positions that can be trusted to map back, the app should render each page to an image itself and apply the pre-resize approach, shrinking the image to fit the model's limits before upload.